After a timeout or a `5xx` response, a client that was creating a Claude Tag Bundle should pause briefly and then list the organization's Bundles before resending anything. The reason is duplication: a second create request makes a second Bundle. A developer might reach for an `Idempotency-Key` to guard against this, but no endpoint in the Claude Tag API takes one. The API manages Claude Tag in Slack, is in beta, and is open to Claude Enterprise organizations only. Bundle creation is its one exception to safe repetition.